**Which import line does a vault class need?**

A quick way to place a Claude Managed Agents vault class (beta) in the Anthropic Java SDK is to ask whether it describes the vault or a credential within it. `VaultCreateParams` describes the vault, so it comes from `com.anthropic.models.beta.vaults`. `CredentialCreateParams`, `CredentialUpdateParams`, `BetaManagedAgentsMcpOAuthCreateParams`, `BetaManagedAgentsMcpOAuthRefreshParams`, `BetaManagedAgentsMcpOAuthUpdateParams` and `BetaManagedAgentsMcpOAuthRefreshUpdateParams` describe credentials, so they come from `com.anthropic.models.beta.vaults.credentials`. A file that only rotates OAuth tokens would import these three:

```java
import com.anthropic.models.beta.vaults.credentials.BetaManagedAgentsMcpOAuthRefreshUpdateParams;
import com.anthropic.models.beta.vaults.credentials.BetaManagedAgentsMcpOAuthUpdateParams;
import com.anthropic.models.beta.vaults.credentials.CredentialUpdateParams;
```